**Completed and dormant `#auth-wg-*` channels in MCP**

Four former Model Context Protocol (MCP) Discord channels are archived read-only with no active status at consolidation. `#auth-wg-client-registration`, `#auth-wg-mixup-protection` and `#auth-wg-profiles` were completed, and `#auth-wg-improve-devx` was dormant. The profiles work carries on in the DPoP and Workload Identity Federation threads of `#auth-ig`, the MCP Authorization Interest Group's channel. Client registration, mix-up protection and the best-practices guidance topic continue as `#auth-ig` threads as needed.